**I keep seeing the Compliance API mentioned in our Claude rollout planning. Is it only a read-only log, or can it do more?**

It does more than report activity. Anthropic's Compliance API provides three things: an Enterprise activity feed, chat retrieval and chat deletion. The feed is the part that resembles a log, while the other two capabilities let you retrieve chats and delete them. The Claude Academy AI-native SDLC playbook includes the Compliance API among the resources a platform team needs for setting up its controls. It sits near the end of the playbook's rough rollout order, after monitoring and the analytics dashboard and before the security model.